**What does Claude Security actually do? Our team can't security-review every PR.**

That gap is the problem it targets. Most engineering teams lack the reviewer-hours and the specialist skills to catch sophisticated vulnerabilities across every change, and many issues slip past anyone who isn't thinking like a security reviewer. Claude Security is a capability built into Claude.ai that keeps watch over your codebases for vulnerabilities, follows each finding until it is fixed, and proposes targeted patches. You or your teammates review those patches and apply them. It aims to surface issues that traditional methods often miss. Keep in mind that it is a beta feature, and it is available to Claude Enterprise accounts.